# Architecture brief: where browser use work happens

This brief describes an application that pairs `claude-fable-5-2` with Claude's browser use tool, and it traces which side of the API does each job.

**Model support.** The tool supports three Fable models (`claude-fable-5-2`, `claude-fable-5-1`, `claude-fable-5`) and three Mythos models (`claude-mythos-5-2`, `claude-mythos-5-1`, `claude-mythos-5`), alongside several Opus, Sonnet, and Haiku models.

**What Anthropic provides.** Anthropic defines the toolset. Adding a single `browser_toolset_20260801` entry to a request's `tools` array makes 27 member tools available to Claude by default. A member tool is one browser action, such as `navigate`, `read_page`, `left_click`, or `screenshot`. Four additional members become available when the optional members are enabled.

**What the application provides.** Browser use is a client toolset, so the browser belongs to the application. Every member call that Claude returns is carried out against the application's own browser automation, and none of it executes on Anthropic's side.

**Data handling.** The tool is eligible for zero data retention (ZDR), and restrictions apply to Covered Models. Because it is a client-side tool, Anthropic does not run the browser actions and does not retain page content beyond standard API handling.

**Risk that comes with live pages.** Claude reads and acts on real webpages. Two consequences need attention before deployment:

- Everything that a page supplies is untrusted input.
- The actions that Claude takes can have real effects.

The application executes the calls, so its browser is the place where those effects occur.